Halfway through a Chat conversation in Claude Desktop on third-party (3P), a paralegal types, "Ask me for permission to my Contracts folder and I'll approve it." No permission prompt appears.

Chat is built to behave this way. The tool for requesting folder access is removed from Chat conversations, and the app refuses folder grants to a Chat conversation even when the request comes through internal interfaces.

The paralegal has three other routes. She can attach the files, which gives Claude read-only access to them. She can add the folder to a project in Claude Desktop and start a new conversation inside that project, where Claude can list and read the files but not change them. Or she can start a task, since tasks have access to granted folders and a code-execution environment.